A developer who needs to manage Claude Managed Agents resources should first check whether the project uses Terraform today. If it doesn't, adopting the Anthropic Terraform provider is not the recommended route. The tool to reach for in that case is the Anthropic CLI, specifically its `ant apply` command.